One question settles the networking mode for a Claude Managed Agents (beta) cloud environment: can the agent's destinations be written down ahead of time? Only if they cannot is `unrestricted` networking justified. Otherwise the lower-risk choice is `limited` networking with the hosts spelled out. An agent that calls `api.example.com` and also pulls packages from the package manager hosts (public registries and code hosts) would get this `networking` value:

```json
{
  "type": "limited",
  "allowed_hosts": ["api.example.com"],
  "allow_package_managers": true
}
```